To keep watch on prime brokers, exchanges, custodians and other counterparties, an investment firm can have agents run on a schedule. Through credit-data connectors, they follow the ratings, spreads and news on those counterparties. This is the counterparty monitoring setup that Anthropic describes in the risk management chapter of its guide "The AI investment firm".